**Where the generated context should be stored**

Marcus, a backend developer, runs two indexes over his company's reports: a vector index and a BM25 index. He already has Claude writing a short description of where each piece of text sits in its report, but he saves those descriptions in a separate table and still indexes the bare text. Search quality hasn't moved.

He has done half of contextual retrieval. In this technique for RAG (retrieval-augmented generation) pipelines, the snippet that Claude generates is merged with the original chunk into a single piece of text called a "contextualized chunk." That merged text, not the bare chunk, is what both the vector index and the BM25 index receive. In Python, with the snippet in `snippet` and a `retriever` object:

```python
contextualized_chunk = snippet + "\n" + text_chunk
retriever.add_document({"content": contextualized_chunk})
```